**We've run Zoom RTMS for meetings and are adding webinars and Video SDK. My understanding is that webinars use `meeting_uuid` like meetings do, and only Video SDK switches to `session_id`. Correct?**

Yes. According to the RTMS lifecycle document in the partner-built Zoom plugin (anthropics/knowledge-work-plugins repository), the identifier to store when tracking a session is `meeting_uuid` for meetings and webinars and `session_id` for Video SDK sessions. Its example covers all three with one expression and saves the result as `idValue`, next to a `startTime`:

```javascript
activeSessions.set(streamId, {
  startTime: Date.now(),
  idValue: payload.meeting_uuid || payload.session_id
});
```

In that code, `activeSessions` is the Map of active sessions, and its key `streamId` is the payload's `rtms_stream_id`. The `meeting_uuid` or `session_id` lives in the stored value.